# Questions and answers: shortening the agent loop on the Claude API

**My chat sessions get long and users wait on every reply. How should I compact?**
Compaction swaps earlier turns for a summary. For this situation, use compaction on demand (beta `compact-2026-09-04`) in the background instead of compacting at a token threshold. Request the summary early, because the turns that go out while it is being written have to fit in the context window with the full history.

**How much waiting does that remove?**
The Claude Cookbook's demo of November 2, 2026 worked ten claims in a single conversation. Background compaction's worst wait was 4.9 seconds, in line with the 5.4 seconds seen with no compaction. A 50K-token threshold produced one 21.4-second turn. Timings shift with service conditions.

**My agent looks up several unrelated facts before it decides. What helps?**
Hand the lookups to subagents, which are helpers that each take one independent piece and report back. The same Cookbook guide kept Opus 5.5 as the main agent making the decision on a claim and gave three fact lookups to Haiku 5.5 subagents, which are faster and cheaper.

**Do the subagents need the reference material?**
In that example they did not. The underwriting manual was given to Opus 5.5 only, since the Haiku 5.5 subagents just looked up facts. The answers were checked to ensure that accuracy held, and a similar check belongs in your own setup.

**Do I have to build subagents myself?**
On the Messages API you create each subagent as a separate request. The Agent SDK and Claude Managed Agents both come with their own subagent support.